The developer of a recipe-publishing site has an agent format cookbook chapters, with an automatic check afterward. She would like to show editors the checker's thoughts live, or at least prove it hasn't frozen.

Claude Managed Agents (beta, header `managed-agents-2026-04-01`) provides the second of those. When a session has an outcome, a grader evaluates the work against a rubric, and while it runs the stream emits a heartbeat:

```json
{
  "type": "span.outcome_evaluation_ongoing",
  "id": "sevt_01ghi...",
  "outcome_id": "outc_01a...",
  "iteration": 0,
  "processed_at": "2026-03-25T14:02:10Z"
}
```

The grader's internal reasoning is opaque, so this event says only that grading is underway. It suits a "still checking" indicator. For text editors can read, she waits for `span.outcome_evaluation_end`, whose `explanation` summarizes which criteria passed or failed, or confirms the rubric is satisfied.